**Q: My Claude agent should only get the deploy tool after tests pass. Rebuilding the tools array each phase seems bad for caching. Options?**

Use mid-conversation tool changes on Claude Platform. This feature lets you offer a tool or withdraw one partway through a conversation without changing the tools array. Because the array stays the same, the cached prefix, which is the prompt content that prompt caching reuses between requests, remains valid.

In your workflow, that means offering the deploy tool once the tests succeed and withdrawing it again when the deployment phase ends, all within the same conversation and with the tools array left alone.